**Q: I thought one C# SDK release added the whole batch of "5" models. We're pinned to 12.33.0, so do we have support for claude-opus-5 too?**

No, they were added in separate releases of the Anthropic C# SDK:

- `claude-sonnet-5`: version 12.33.0 (2026-06-30)
- `claude-opus-5`: version 12.39.0 (2026-07-24)
- `claude-fable-5-1` and `claude-mythos-5-1`: version 12.45.0 (2026-09-01)

Your pinned 12.33.0 is the release that introduced `claude-sonnet-5`, and it came out almost a month before `claude-opus-5` was added. Moving to 12.39.0 picks up SDK support for `claude-opus-5`, and moving to 12.45.0 covers all four of these models.